A veterinary clinic uses an in-house assistant whose Model Context Protocol (MCP) client was written before the stateless redesign and knows only the older protocol version. The office manager, Colleen, learns that their scheduling vendor has upgraded its server to support both the old and the new versions, and she wonders whether the assistant will stop working.

MCP proposal SEP-2575, "Make MCP Stateless" (created 2025-06-18, status Final), describes this pairing. The old-only client sends initialization, the opening handshake, as it always has. The server supports the earlier version, so it answers the initialization per the spec. Client and server then communicate using the older version.

This outcome depends on the server still supporting the pre-SEP version, which the proposal makes optional (a MAY). Colleen can ask the vendor to confirm that it will keep that support. The current MCP specification supersedes the SEP wherever the protocol changed later.